Hiro's invoice-processing agent in Go uses a structured output format and custom stop sequences. Before asking for the history to be summarized, he planned to clear those settings by hand and restore them later.

The tool runner in the Anthropic Go SDK already does this. When `CompactBeforeNextTurn()` triggers a compaction (a summary that replaces the history, under the `compact-2026-09-04` beta), the runner leaves these out of that request:

- `ContextManagement`
- `StopSequences`
- a `ToolChoice` that forces tool use (`any` or `tool`)
- the output format: `OutputConfig.Format` or `OutputFormat`, and the `OutputConfig.Format` of each entry in `Fallbacks`

The API doesn't accept them together with the `Compaction` param, and the runner sends them again afterwards. One case differs: while `ContextManagement` has a `compact_20260112` compaction edit, the compaction is not sent and the runner returns an error.